**Exercise: reading incomplete rows in Claude Enterprise cost reports**

Cost and usage reports from the Claude Enterprise Analytics API can be grouped by fields such as `model` or `product`. For each observation, decide whether it signals a bug in your code.

1. A report grouped by `model` contains a row where both `model` and `context_window` are `null`.
2. A chart spanning October and November 2026 has one series named `no-model` and another for `null`.
3. A report grouped by `product` shows cost under `product: null`. A later request for the same recent day shows less there.
4. Some cost from the last few hours is missing from `user_cost_report`.

**Answers**

1. Not a bug. Usage or cost with no attributed model has `model: null`, and `context_window: null` can accompany it. Code execution is one example, and some flat fees are another.
2. A bug in the chart. Before November 1, 2026 (UTC), some unattributed rows carry `model: "no-model"` in place of `null`. Both values should be handled identically, so they belong in a single series.
3. Not a bug, provided storage handles it. `product: null` marks usage or cost without a known product, and that can include some from the most recent hours, which a later data refresh assigns to a product. When recent days are requested again, the new rows must replace the stored ones. Merging them would count the same cost twice.
4. Not a bug. Recent usage and cost in `product: null` rows has no user either, so both `user_cost_report` and `user_usage_report` exclude it. A later refresh fills in the product, plus the user where one exists.